`scheduledTasksEnabled` in Claude Desktop on 3P pauses scheduled tasks rather than erasing them. Turning this managed-configuration key off keeps existing scheduled tasks, and they run again when the key is turned back on. There is one side effect while it is off: those tasks no longer keep their project's chats and tasks from being deleted under a retention period.